Input material can be waiting in the sandbox when a Claude Managed Agents session begins. For a standalone file, the route is an upload through the Files API followed by attaching `{type: "file", file_id, mount_path}`; the agent can read that file but cannot modify it. For source code, the developer provides a repository URL, may add `mount_path` or `checkout`, and supplies the token (`authorization_token`) during session setup. That second resource type is `github_repository`.